**Where `computer_20251124` still avoids an error**

`computer_20251124`, the older computer use tool type, triggers a 400 error from Claude Fable 5.2 on all platforms but one, and that one is Amazon Bedrock. Anywhere else, replace the declaration with this toolset and adapt the agent loop to it:

```text
computer_toolset_20260801
```

Teams upgrading from Claude Mythos 5 to Claude Mythos 5.2 face the identical change, with the same Amazon Bedrock exception.